The QuickStart plugin for Claude lists three tools that fall outside its record, report, preference and attachment groups. They are `notifications`, `todo_list` and `submit_contact_support_request`. The other 21 of the 24 tools on this accounting plugin's Claude marketplace listing have names that refer to records, reports, preferences, or attachments and files.